**Why an empty object turns into `[]`, and the `stdClass` fix**

An empty JSON object that is decoded and then re-encoded can reappear as `[]`. In the Anthropic SDK for PHP this matters for request bodies and for response bodies the SDK passes on. The cause is calling `json_decode()` with `associative` set to true, and the remedy is decoding to `stdClass`. Reviewers mark such associative decoding of re-encoded JSON as "Important", as directed by `REVIEW.md` in anthropics/anthropic-sdk-php.